**How one day appears in the legacy cost report**

August 1, 2025 shows up in the legacy Claude API cost report as the span from `2025-08-01T00:00:00Z` to `2025-08-02T00:00:00Z`, one UTC midnight to the next. The first instant is included and the last is excluded. Those bounds are the fields `starting_at` and `ending_at`, and the day's cost items sit beside them in an array named `results`. Together the three fields form a time bucket, one entry in the `data` array returned by Get Cost Report (`GET /v1/organizations/cost_report`). New integrations should prefer `GET /v1/organizations/analytics/cost` from the Usage and Cost Analytics API.